**Design note: the layers that limit web access in Claude Managed Agents**

Three sets of rules can narrow what `web_search` and `web_fetch` reach in a Managed Agents session (beta header `managed-agents-2026-04-01`).

**The environment.** These tools run on Anthropic's servers, outside the sandbox, so the environment's influence depends on its type. A cloud environment with `limited` networking extends its `allowed_hosts` list to both tools. Environments with `unrestricted` networking place no limit on them, and neither do self-hosted environments.

**The agent.** The `allowed_domains` or `blocked_domains` list on a tool's entry in the agent toolset tightens access beyond whatever the environment permits.

**The organization.** Web search and web fetch settings on the **Capabilities** page of the Claude Console reach into sessions too. For search, an organization-level domain restriction combines with the agent's lists, and the agent sees only results that pass both. For fetch, a URL has to satisfy the organization's allowed or blocked domains as well as the agent's per-tool lists. The check extends to redirects: the URL a redirect points to must pass as well. If any list excludes the URL, the agent gets an error result.

Administrators can also switch either capability off on that page. Disabling web search makes `web_search` calls come back as error results, and turning off web fetch does the same to `web_fetch` calls. In both cases the session keeps running.